Allowing an upload because it names a conversation the AI security server approved earlier is unsafe in Inference hooks, a Claude Enterprise feature whose file checks are in beta. The identifier is whatever the app sent, it is `null` without a session, and it shows neither that the conversation exists nor that it belongs to the member. Requests about uploads can be told apart by a `file` object in place of `messages` and `model`, and by `type` equal to `"file"`. The unreliable field is the file frame's `session_id`.